# Reviewer's checklist: skill paths and tool names in a Bedrock agent's Terraform

This checklist is for reading a configuration that declares `anthropic_beta_bedrock_agent`, a Managed Agents agent on Amazon Bedrock. The resource belongs to the Anthropic Terraform provider, whose only official source address is `anthropics/anthropic` and which is in public beta.

**1. Check the `path` of any `skills.sandbox_path` block.** The attribute is optional and gives the absolute path of a folder, as in `skills = [{ sandbox_path = { path = "/workspace/skills" } }]`. Confirm each of these conditions:

- The value uses printable ASCII characters only, and no more than 1024 of them.
- No segment is "..".
- It includes no template variable. The `{session_id}` variable, which `skills.s3_mount.s3_uri` accepts as a folder name, has no place here.
- It is neither `/mnt/memory` nor a location under that folder, since sessions write there.

**2. Check the block names in `tools`.** An entry can use four optional blocks. They are spelled `agent_toolset_20260401`, `custom`, `mcp_toolset` and `memory_toolset_20261030`. Two of the names end in digits, and the suffixes differ: `20260401` for the agent toolset and `20261030` for the memory toolset.

**3. Check the tool names in `tools.agent_toolset_20260401.configs`.** This list holds configuration overrides for individual tools, and the schema provides an optional block for eight of them. Two have names beginning with `web_`: `web_fetch` and `web_search`. The other six are `bash`, `edit`, `glob`, `grep`, `read` and `write`. A name outside those eight isn't part of the `configs` schema.